**Two browser tabs from the same user share a cache key in our app, and now Claude Haiku 5.5 thinking blocks fail with `kind=unrelated` / `pattern=foreign_prefix`. Related?**

Almost certainly. That result means a `thinking` block from one conversation was sent in another. Under the Claude API's preserved thinking, which Claude Haiku 5.5 has, each block is bound to the conversation that produced it. This is a session-keying bug rather than a prefix edit (a change to earlier turns), so the fix is the key: give each conversation its own.

If you intended the tabs to share reasoning, that isn't possible across conversations. A branch that replays the history unchanged up to the fork keeps its reasoning; any other new conversation starts from a summary.